After moving his Claude login parameters out of the URL and into a server-to-server call, the maintainer of a community gardening forum discarded the random values once they were sent. When the callback arrived, he had nothing to compare it with.

With a pushed authorization request in Sign in with Claude (beta), Steps 2 to 4 (checking the callback, exchanging the code, validating the ID token) still use the stored `state`, `nonce` and code verifier. Generate fresh ones on each click. In Python with authlib:

```python
import secrets
from authlib.oauth2.rfc7636 import create_s256_code_challenge

state = secrets.token_urlsafe(32)
nonce = secrets.token_urlsafe(32)
code_verifier = secrets.token_urlsafe(64)
code_challenge = create_s256_code_challenge(code_verifier)
```

The request to `https://auth.claude.com/v1/oauth/par` includes `state`, `nonce` and `code_challenge`. Afterward, save `state`, `nonce` and `code_verifier` in the user's session together with the returned `request_uri`.